To keep requests short, a home-renovation estimator trims old customer messages out of the conversation before each call to the Messages API, then sends the rest back with the model's thinking blocks included. After a move to Claude Fable 5.2, long conversations start failing with a 400 error.

The cause is the prefix check, which Claude Fable 5.2 applies to each request. It fails when `system`, `tools`, or earlier messages change mid-conversation and thinking blocks are then sent back. Thinking that already follows the change is invalid, so a later request containing it is rejected.

The estimator is exposed because its own code builds the `messages` array. Its developer should examine what that code alters between requests and fix those edits. Nothing changes for conversations whose history is managed by Claude Code, claude.ai, Claude Managed Agents, or the Claude Agent SDK.